**Design note: the case set for a first eval of Claude models**

*Purpose.* An eval grades model answers on a set of cases, each of which is an input with its expected answer. This note records the rules for shaping that set, following Claude Academy's Introduction to Evals course. The overriding goal is a mix of cases that looks like what production sends.

*Where cases come from.* Cases are task-specific and are built from our own real inputs. Sample data would only show how a model does on samples.

*Grading.* The set will be run again and again, so everyday grading has to work without a person.

*Volume or polish.* We favor volume. For the same effort, many automatically graded cases tell us more than a few that were carefully graded by hand.

*Edge cases.* An edge case is an unusual input that production still sends, such as a scanned report. We stratify them, which means each kind gets about the share of cases that it has in production. If scanned reports are 5% of what arrives, they make up about 5% of the set.

*Size.* Teams often read "volume" as hundreds of cases, but 20 to 50 simple cases are a great start. The course's fictional consultancy, Meridian, settled on 50 project reports:

| Kind of report | Cases |
|---|---|
| Typical | 30 |
| Covers several projects | 10 |
| No risk section | 10 |

Both unusual kinds reach Meridian often enough that it wants them covered. A team with a different production mix would choose a different split.